**Where to save an Anthropic API key on GitHub**

To make an Anthropic API key available to a workflow without committing it, create a repository secret. In the repository's Settings, the "Secrets and variables" → "Actions" page has a "New repository secret" button. The secret is named `ANTHROPIC_API_KEY`, and the key itself is pasted in as its value. This is the setup described for the Claude Code Base Action, `anthropics/claude-code-base-action`, the GitHub Action that runs Claude Code in workflows.